Two complaints reach the maintainer of a home-automation scripting assistant: chat explanations ramble, and long script-writing jobs sometimes end unsolved. She wonders whether one length setting on the Claude API handles both.

Two separate levers apply. For the rambling, the prompt should ask for shorter answers. In Anthropic's tests this saved about 13%, from 39% fewer output tokens, with no quality cost and faster responses.

For the unsolved jobs, the lever to test is a higher `max_tokens`, the request's cap on output. Raising it saves nothing, but it can buy quality. At 64,000, cost per solved task did not rise and latency was neutral. Up to 57 points more tasks were solved on one coding benchmark, while another benchmark showed no gain, so she should confirm the effect on her own script jobs before counting on it.